# How to page through Message Batches with curl

The Claude API's List Message Batches endpoint (`GET /v1/messages/batches`) uses cursor pagination, meaning that you name an object's ID and the API returns the page next to that object. These steps walk the whole list.

**1. Request the first page.** Send the version header and your API key as a bearer token:

```bash
curl https://api.anthropic.com/v1/messages/batches \
    -H 'anthropic-version: 2026-10-21' \
    -H "Authorization: Bearer $ANTHROPIC_API_KEY"
```

This request sets no `limit`, so the default page size of `20` applies. To change it, add `limit` with a number between `1` and `1000`.

**2. Check `has_more`.** This boolean in the response tells you whether further results exist in the direction that you requested. When it is `false`, stop.

**3. Move forward.** Copy `last_id`, the ID of the final item in `data`, into the `after_id` query parameter. The API answers with the page immediately after that object:

```bash
curl "https://api.anthropic.com/v1/messages/batches?limit=100&after_id=$LAST_ID" \
    -H 'anthropic-version: 2026-10-21' \
    -H "Authorization: Bearer $ANTHROPIC_API_KEY"
```

Here `$LAST_ID` is a shell variable that you set from the previous response. Repeat steps 2 and 3 until `has_more` is `false`.

**4. Move back when needed.** Take `first_id`, the ID of the opening item in `data`, and send it as `before_id`. The response is the page immediately before that object.

Both `after_id` and `before_id` are optional strings, which is why the request in step 1 works with no cursor at all.